A retirement-income specialist has a client who is overweight in one part of the portfolio and who also has a deposit and a withdrawal coming up. She wants to know whether a drafted plan will take that moving money into account or simply list sales.

The portfolio-rebalance-review skill in Anthropic's Claude for Financial Advisors plugin sets an order of work for this. It tells Claude to check pending cash flows before a sell appears in the draft rebalance plan. The flows it names are contributions, withdrawals and RMDs (required minimum distributions).

The check therefore comes first and any sell comes after it. The result is still a draft for advisor review, and the skill never places an order. If she wants to see a plan built on contributions only, she can request it as an alternative approach, drafted beside the first plan.